Billing code for requests that use the Claude API's advisor tool (beta) needs figures per iteration, for two reasons. First, the response's top-level totals cover only the executor model, the one that does the task, and omit the advisor model's tokens, which are billed at a different rate. Second, each executor iteration sends the conversation again with earlier output included, so the summed `input_tokens` exceeds the size of any one prompt. The complete breakdown that addresses both points is in `usage.iterations`.